Tomás is a data engineer who has watched agents spend the start of every run working out how to use the same library again. He wants to write the know-how down once and let every agent share it.

Anthropic's research-desk workshop for Claude Managed Agents, in the cwc-workshops repository, does this with a custom Skill, a set of instructions that agents load on demand. The file is `skills/edgartools/SKILL.md`, and it serves as the desk's manual for pulling SEC data with the `edgartools` library.

The Skill is uploaded once via the Skills API and attached to the analyst agents. It is versioned and shared by every analyst. The analysts load it when they need it instead of rediscovering the API every session. In the workshop app, the upload happens when Tomás clicks **Staff the desk** on the Setup tab.